Where is the output of the tools Claude called? A developer at a catering company is printing conversations in his screening service and keeps looking for a speaker named "tool" that never shows up.

His service is an AI security server for Inference hooks, the Claude Enterprise-only feature where Anthropic posts governed requests for an allow or deny verdict. Entries in the `messages` array have a `role` of `user` or `assistant`. Tool results sit under `user`, matching the content model of the public Messages API. Each entry's `content` is an array of blocks told apart by `type`: `text` (with the words in its `text` field), `tool_use`, `tool_result`, or `attachment`. In Python he should branch on the block type:

```python
for message in frame["messages"]:
    for block in message["content"]:
        if block["type"] == "text":
            print(message["role"], block["text"])
        elif block["type"] == "tool_result":
            print("tool output:", block["content"])
```